**I figured hitting Uninstall on the Claude Code VS Code extension wipes everything for good. Is that the end of it?**

Not entirely. Choosing **Uninstall** for **Claude Code** in VS Code's Extensions view removes the extension, but two things remain to consider. The extension leaves data behind, and the Claude Code CLI, the `claude` command-line tool, can reinstall the extension.

After uninstalling, you can handle both as follow-up steps: remove the data that the extension left, and keep the Claude Code CLI from reinstalling it. If your aim is only to turn the extension off, choose **Disable** in the same view, which keeps it installed.